The Anthropic C# SDK's versioning policy pairs two exceptions with a commitment. The commitment is that backward compatibility is taken seriously, so developers can rely on a smooth upgrade experience with the `Anthropic` NuGet package. The exceptions are the breaking changes allowed in minor versions despite the general use of Semantic Versioning (SemVer): changes to internals that are technically public but not intended or documented for external use, and changes that aren't expected to impact the vast majority of users in practice.